**Four failures shared by Bash and file operations in code execution**

Shell commands and file edits in the Claude API code execution tool can fail in four shared ways, and each has its own `error_code` in the tool result. Exceeding the rate limit for tool usage yields `too_many_requests`. A call that runs beyond the maximum execution time is reported as `execution_time_exceeded`. If the parameters given to the tool are invalid, the code is `invalid_tool_input`. A temporary loss of tool availability shows up as `unavailable`. An error handler can expect all four from both the Bash sub-tool and the text editor sub-tool.